Before buying hardware, a developer at a parking-garage operator wants to know how far one private link from Claude to the company's tool servers can grow. That link is an MCP tunnel in Claude Enterprise, and five counts cap each tunnel:

| Item | Maximum per tunnel |
| --- | --- |
| Routes | 100 |
| Tunnel clients (pods or hosts that run the tunnel stack) | 4 at a time; run 3 at most |
| Certificate authorities (CAs) that aren't revoked | 2 |
| Connect tokens that aren't revoked | 20 |
| Setup tokens that aren't revoked | 20 |

Expired CAs and expired tokens stay in these counts until they're revoked. A sixth number applies to the whole organization: it can have 10 tunnels that aren't archived. Her sizing sheet therefore allows 100 routes and three hosts for each tunnel, and no more than 10 unarchived tunnels company-wide.